**Q: I figure if I call the Zoom Video SDK setup methods in the wrong order, I'll get an error and can fix it then. True?**

Don't count on that. The Zoom plugin's web reference (anthropics/knowledge-work-plugins) says the Zoom Video SDK for Web has a strict lifecycle and that breaking it causes silent failures. The five steps, in order, are: create the client, initialize it, join the session, get the media stream, and start media.

```javascript
const client = ZoomVideo.createClient();                          // 1
await client.init('en-US', 'Global', { patchJsMedia: true });     // 2
await client.join(topic, signature, userName, password);          // 3
const stream = client.getMediaStream();                           // 4
await stream.startVideo();                                        // 5
await stream.startAudio();
```

The third argument to `init` is an options object, and `{ patchJsMedia: true }` is the one used in the quick start.